**How do I get a Claude Code conversation out of the terminal so a teammate can read it?**

*I just had a really useful debugging session in Claude Code and want to pass it along to a colleague. Is there something built in, or do I have to copy it all by hand?*

A slash command exists for exactly this purpose. Version 1.0.44 of Claude Code, released July 7, 2025, introduced `/export`, a command for quickly exporting a conversation so that it can be shared. Type it inside the session you want to hand over:

```
/export
```

If you aren't sure your copy is recent enough to include `/export`, run `claude --version` and check that you are on 1.0.44 or later.